**Vaults in Claude Managed Agents: where MCP credentials live (Java SDK)**

Claude Managed Agents separates the description of an MCP server from the secret needed to call it. The agent declares each server by name and URL only, with no authentication. The credentials sit in a vault, a container that holds credentials for MCP server URLs, and a session gains access to them by attaching one or more vaults when it is created. In the Anthropic Java SDK, these calls are under the beta namespace, `client.beta()`.

A vault is created from `VaultCreateParams`, which comes from `com.anthropic.models.beta.vaults`. Besides a display name, the vault accepts metadata. One use is to record which of your own users the vault belongs to, for instance under the key `external_user_id`. Metadata values are wrapped with `JsonValue.from(...)`, imported from `com.anthropic.core.JsonValue`.

```java
import com.anthropic.core.JsonValue;
import com.anthropic.models.beta.vaults.VaultCreateParams;

var vault = client.beta().vaults().create(VaultCreateParams.builder()
    .displayName("Alice")
    .metadata(VaultCreateParams.Metadata.builder()
        .putAdditionalProperty("external_user_id", JsonValue.from("usr_abc123"))
        .build())
    .build());
System.out.println(vault.id()); // "vlt_01ABC..."
```

The ID that comes back begins with `vlt_`. Once a credential for the MCP server's URL has been stored in the vault, that ID goes to `addVaultId` on the session builder, alongside an existing agent and environment:

```java
var session = client.beta().sessions().create(SessionCreateParams.builder()
    .agent(agent.id())
    .environmentId(environment.id())
    .asyncTools(BetaManagedAgentsSessionAsyncToolsEnabledParams.builder().build())
    .addVaultId(vault.id())
    .build());
```

To archive the vault, pass the same ID to `client.beta().vaults().archive(vault.id())`.